**Q: How do I find out how many tokens a document is, in Python, before feeding it to Claude?**

Call `client.messages.count_tokens` in the Anthropic Python SDK and read `.input_tokens`. The Claude Cookbook context engineering notebook (March 20, 2026) does this with `claude-sonnet-4-6` and caches results in an in-memory dict so repeat runs are fast:

```python
import anthropic

client = anthropic.Anthropic()
MODEL = "claude-sonnet-4-6"

_token_cache: dict[str, int] = {}

def count_tokens(text: str) -> int:
    if text not in _token_cache:
        _token_cache[text] = client.messages.count_tokens(
            model=MODEL, messages=[{"role": "user", "content": text}]
        ).input_tokens
    return _token_cache[text]
```

The text goes in as a single user message. Because the count comes from the API, the cache saves a request whenever the same text is counted again. Set `ANTHROPIC_API_KEY` first.